A security engineer at a logistics firm oversees several agents that already reject oversized and badly formatted messages. Her worry is the well-formed message that hides an order to the agent, sometimes disguised through encoding.

The Enterprise tier of Anthropic's guide "Zero Trust for AI agents", the level it says most organizations with significant deployments should target, addresses this. For input sanitization, the Enterprise capability is content filtering with known attack pattern detection. The guide lists three steps: deploy pattern matching for known injection techniques, filter encoded payloads, and block inputs containing suspicious instruction patterns. All of this happens before the data is passed to the agent.

According to the guide, these filters catch more sophisticated injection techniques. Because each tier builds on the one before it, she keeps her existing schema checks and length limits and adds the content filters to them.